**User profile catch-up for organization webhooks**

User profile events are the group of organization webhook events (Claude API, beta) about Anthropic restricting or banning one of your user profiles, or ending that restriction or ban. Their delivery isn't live, so Anthropic doesn't send them. The catch-up step for this group is to list your profiles by enforcement status. Any profile that does not appear in those lists has no open enforcement action.